A planning analyst at a hotel group faces two different questions: why fourth-quarter revenue moved against the third quarter, and why December's operating expenses missed the budget. One compares periods and the other compares actuals with a plan.

A single command in Anthropic's Finance & Accounting plugin handles both. The plugin's README shows `/variance-analysis` with either a prior period or the budget after `vs`:

```
/variance-analysis revenue 2024-Q4 vs 2024-Q3
/variance-analysis opex 2024-12 vs budget
```

The first analyzes revenue variances between two quarters. The second investigates operating expense (opex) variances against budget for one month. The example workflow ends with a step for the user: review the waterfall analysis and provide context on unexplained variances. The analyst supplies what she knows about any movement left unexplained.